**Q: I keep seeing "Blast Radius" mentioned alongside Claude Code. What is it, and where does it live?**

Blast Radius is a Claude Code mod. A mod is a plugin with a hooks module that can change what Claude Code does and draw its own interface. This one holds a risky shell command, such as `rm -rf` or `git reset --hard`, and shows you what the command would change before it runs.

It lives in the `anthropics/claude-code-playground` GitHub repository, in the folder `claude-code/mods/blast-radius`. Its README says it is shared as a small, complete example of a mod that pauses a tool call and asks the user to decide. To try it for one session, run this from `claude-code/mods` in a clone of the repository:

```bash
claude --plugin-dir ./blast-radius
```